`alb_dns_name` and `alb_zone_id` are outputs of the Claude apps gateway AWS Terraform module (anthropics/claude-code) used after the apply to give developers a privately resolvable hostname. In a Route 53 private hosted zone, the operator aliases the host of `public_url` from `gateway.yaml` to the Application Load Balancer (ALB). The operator's own name is required because the ALB's `*.elb.amazonaws.com` name can't carry the operator's ACM certificate.

```bash
terraform output alb_dns_name
terraform output alb_zone_id
```